A spare 3072-bit RSA key sits unused in a moving company's Azure vault, and the developer of its Claude inventory-list assistant would like to reuse it as the company's own encryption key.

Customer-managed encryption keys (CMEK) allow an existing Azure Key Vault key of a supported type, but it needs the organization tag first, or verification fails:

```bash
az keyvault key set-attributes \
  --vault-name <your-vault-name> \
  --name <your-key-name> \
  --ops wrapKey unwrapKey \
  --tags anthropic-org-<ORGANIZATION_UUID>=true
```

`<ORGANIZATION_UUID>` is the Anthropic organization UUID in lowercase, with the `org_` prefix removed. Copy it from platform.claude.com/settings/organization in the Claude Console, or from **Organization settings > Organization and access** in claude.ai. The command limits the key to `wrapKey` and `unwrapKey` and replaces the current version's tags, so list any worth keeping in `--tags` as `name=value`. The service principal and role assignment steps are still required.